**Decision guide: standard or beta batch service in the Claude Go SDK**

The Claude Go SDK offers two entry points to the Message Batches API, which runs Messages API requests asynchronously. One question picks between them: does the batch need a beta feature?

If it does not, stay on `client.Messages.Batches` with the ordinary types. If it does, send it through `client.Beta.Messages.Batches` and swap each batch type for its `Beta` twin.

| Purpose | Standard type | Beta type |
|---|---|---|
| Whole batch | `MessageBatchNewParams` | `BetaMessageBatchNewParams` |
| One request | `MessageBatchNewParamsRequest` | `BetaMessageBatchNewParamsRequest` |
| A request's params | `MessageBatchNewParamsRequestParams` | `BetaMessageBatchNewParamsRequestParams` |
| Polling | `MessageBatchGetParams` | `BetaMessageBatchGetParams` |
| Fetching results | `MessageBatchResultsParams` | `BetaMessageBatchResultsParams` |
| Successful result | `MessageBatchSucceededResult` | `BetaMessageBatchSucceededResult` |

The swap reaches into the conversation itself. A standard request lists `MessageParam` values in `Messages`, whereas a beta request lists `BetaMessageParam` values.

Choosing the beta service is half the job, since the feature must also be named. Beta names go in `Betas`, a slice of type `[]anthropic.AnthropicBeta` found on the batch-level struct `BetaMessageBatchNewParams`.

Long outputs are one reason to go this way. With the field below, the cap on `max_tokens` rises to 300,000 for batches on supported models:

```go
Betas: []anthropic.AnthropicBeta{"output-300k-2026-03-24"}
```

Check the model before choosing this beta: Claude Opus 5.6 and Claude Sonnet 5.6 are not among the supported ones.